**Long migrations and quick fixes need different call counts**

A multi-step migration warrants two consultations at minimum: one ahead of committing to an approach, another ahead of announcing completion. A quick fix whose next move is dictated by the tool output just read does not need the executor model to keep asking. The reasoning is that a stronger model helps most the first time, before the plan has hardened. These rules appear in the timing block Anthropic suggests for the advisor tool on the Claude API (beta, type `advisor_20260301`).